The OpenAPI reference is a file in the rest-api skill of the partner-built Zoom plugin, a Claude plugin for planning, building and debugging Zoom integrations that lives in the GitHub repository anthropics/knowledge-work-plugins. It explains that Zoom provides OpenAPI specifications for two uses: generating API clients and integrating with tooling. It lists two official specifications, one for Zoom API v2 and one for the legacy Zoom API v1, and marks both of them as deprecated.